**Planning exercise: searching a log archive inside Claude's code execution container**

A developer wants Claude to find error patterns in a compressed archive of server logs and summarize them in a spreadsheet, using the Claude API code execution tool. That tool runs Bash commands and file operations in a sandbox. Here is how its limits shape the plan.

*Unpacking.* The container includes unzip, unrar and 7zip. The extracted logs have to fit in the 5 GiB of workspace storage, and the workspace directory is the only place where file access is allowed.

*Searching.* fd locates files and rg (ripgrep) searches them. Printing every match is risky, because the bash sub-tool returns `output_file_too_large` when command output passes the maximum size. The prompt can ask for matches to be written to a file and for only a count to be printed:

```bash
rg "ERROR" logs/ > matches.txt; wc -l matches.txt
```

If a later view or edit names a path that doesn't exist, the text editor sub-tool answers with `file_not_found`.

*Aggregating.* The container has 5 GiB of RAM and 1 CPU. The sqlite and bc command-line tools are available for queries and arithmetic.

*Reporting.* openpyxl and xlsxwriter are pre-installed for the spreadsheet. The other file-processing libraries are pyarrow, xlrd, pillow, python-pptx, python-docx, pypdf, pdfplumber, pypdfium2, pdf2image, pdfkit, tabula-py, reportlab[pycairo] and Img2pdf.

*Splitting the job.* Containers are fully isolated from one another and from the host, so one container can't read another's partial results. Each container is also scoped to the request's workspace, as the Files API is.